A support team lead wants a long-standing customer pain fixed, but her opening page runs to five paragraphs of anecdotes and leadership stops reading. She needs to know what a tight opening should contain.

According to the write-spec skill in Anthropic's product-management plugin, the Problem Statement of a product requirements document (PRD) describes the user problem in 2-3 sentences. It says who experiences the problem and how often, and it states the cost of not solving it in terms of user pain, business impact or competitive risk. The skill also asks that the statement be grounded in evidence: user research, support data, metrics or customer feedback.

Her ticket history counts as support data, so she can give it to Claude when running `/write-spec` as the evidence behind the short statement.